**Request headers in the Enterprise Admin Console**

Request headers are one of the settings that administrators manage for Claude Desktop 3P in the Enterprise Admin Console, on the **Connection** page. Use them only for routing and tenant values. The console stores every header value and delivers it to users' apps, so a header is the wrong place for an API key, a bearer token, or any other secret. A secret header should come from a helper script installed on each device instead.